**SigV4 signing for Get Review Item on Claude Platform on AWS**

AWS SigV4 is the request-signing method that the curl sample uses for Get Review Item, the beta Compliance API endpoint for reading a flagged message, on Claude Platform on AWS. Three options do the work:

```bash
--aws-sigv4 "aws:amz:$AWS_REGION:aws-external-anthropic" \
--user "$AWS_ACCESS_KEY_ID:$AWS_SECRET_ACCESS_KEY" \
-H "x-amz-security-token: $AWS_SESSION_TOKEN"
```

`--aws-sigv4` names the region and `aws-external-anthropic`. `--user` joins the access key ID and secret access key with a colon. The `x-amz-security-token` header carries the AWS session token.